A build engineer named Rafael has a nightly script that calls `claude -p` to summarize failing tests. He wants to ask a follow-up question about last night's run, but it isn't in the list that `claude --resume` opens, and `claude --continue` ignores it.

Claude Code leaves sessions created with `claude -p` or the Agent SDK out of the session picker and out of `claude --continue`. Sessions whose first prompt was a `/loop` command are left out of both as well. Rafael has two ways back in. He can resume a `-p` or Agent SDK session by passing its session ID:

```bash
claude --resume <session-id>
```

He can also use the non-interactive form, `claude -p --continue`, which includes `-p`, SDK, and `/loop` sessions.